Benedikt, an accountant who scripts his month-end work in Claude Code, wants a shorter list of instruction sets in his terminal. He no longer needs a newsletter-writing one from his claude.ai account, and he is also curious whether he can drop the PDF one.

The control for an individual synced skill, a skill that Claude Code downloads from a claude.ai account, is on claude.ai. Turning a skill on or off in the skills settings there changes whether it syncs, so switching off the newsletter skill stops it from syncing. The PDF skill is an exception: some of Anthropic's skills, such as `pdf` and `xlsx`, always sync. Benedikt turns off the newsletter skill on claude.ai and can expect `pdf` and `xlsx` to remain under `claude.ai sync` in `/skills`.